**Briefing: creating, copying and updating files in Google Drive API v3**

*Scope.* This briefing covers the write calls described by the google-drive-api skill, which ships in the google-drive plugin of the anthropics/claude-tag-plugins repository.

*Metadata and content take different paths.* Ordinary requests go to `https://www.googleapis.com/drive/v3/`, and content uploads go to `/upload/drive/v3/`. On the ordinary path, `POST /files` creates a file with metadata only. To include content at creation, or to update content later, the caller uses the `/upload` host.

*Headers.* Every request needs `Authorization: Bearer ${GOOGLE_ACCESS_TOKEN}`. Any request with a JSON body also needs `Content-Type: application/json`.

*Create.* The body of `POST /files` is a File resource, the object that describes a Drive file. It can carry `name`, `mimeType`, `parents[]`, `description`, `properties{}` and `appProperties{}`.

```
POST https://www.googleapis.com/drive/v3/files
Authorization: Bearer ${GOOGLE_ACCESS_TOKEN}
Content-Type: application/json

{"name": "report", "parents": ["FOLDER_ID"]}
```

*Reserve IDs.* A client that wants IDs before it creates anything calls `GET /files/generateIds`, which pre-allocates file IDs for later create calls. Its params are `count`, `space` and `type`.

*Update.* `PATCH /files/{fileId}` changes metadata, with the fields to change in the body. `addParents`, `removeParents` and `supportsAllDrives` are its params.

*Copy.* `POST /files/{fileId}/copy` duplicates a file and works on Google Workspace files too. The body is a File resource for the copy, usually giving `name` and `parents[]`.